`ShareRawDataDelegate` is the delegate class in the Zoom plugin's raw-data screen-share example for the Zoom Video SDK. Its constructor accepts a `std::function<void(YUVRawDataI420*)>` callback and stores it as `frameCallback_`. Every frame it receives is forwarded to that callback, where the app might save the frame to a file, apply effects or send it to an encoder.

```cpp
ShareRawDataDelegate(std::function<void(YUVRawDataI420*)> callback)
    : frameCallback_(callback) {}

// in onRawDataFrameReceived
if (frameCallback_) {
    frameCallback_(data);
}
```